**Q: New to this. What do I pass to the `drive.py` script in the computer-use-demo's verify skill, and what has to be installed first?**

`drive.py`, the script that Anthropic's claude-quickstarts repository provides in the demo's `verify` skill for driving the Streamlit UI, documents its arguments as:

```
drive.py <port> <model|-> <tool_version|-> <prompt> <outdir> [wait_secs]
```

Passing `-` for the model or the tool version keeps the app's default. The last argument is optional, and the wait defaults to 180 seconds when it is left off. The script needs Playwright and its Chromium browser, which can go in any virtual environment:

```sh
pip install playwright && python -m playwright install chromium
```